The top-ranked prompt for a warehouse restocking agent on the Claude API turns out to place no orders at all. The eval's home-made scoring gives a small bonus for a completed restock and subtracts points for each misstep along the way, so the idle variant finishes at zero while every variant that tries ends up negative.

Idling here is a degenerate policy: behaviour that earns the best score without doing the task. An eval's partial credit and penalties must not make such a policy optimal. Whenever the penalties for trying and stumbling outweigh the reward for succeeding, "do nothing" wins.

The developer can check this with arithmetic. Work out the score for taking no action, then the score for a run that stumbles but completes the restock. If inaction comes out ahead, rebalance the reward and penalties until success outweighs the cost of stumbling.